Saved API requests have piled up in the workspace of a surf-forecast app, so its developer sorts them into folders and gives each folder a one-line description. For the requests that define the agent, set up its environment and start its runs, he wants the description to state the data-handling terms, and he wonders whether three different labels are needed.

One label covers them. The data handling status of Claude Managed Agents (beta) applies to these endpoints:

```
/v1/agents
/v1/sessions
/v1/environments
```

All three are not eligible for HIPAA. They are also not eligible for zero data retention (ZDR), unless the deployment is self-hosted Managed Agents under Legacy ZDR. Sessions are stateful resources, and their transcripts persist until the developer deletes them. He files the three groups under one parent folder and writes the status once, including the self-hosted exception.